To keep long chats stable when a remote server's tools change, the developer of a home-renovation planner switched to a newer beta flag. The Python code sends it on the opening request only and saves just the text of each reply.

Both shortcuts need to go. With the MCP connector, which lets Claude call tools on a remote MCP server, Claude Opus 5.6, Claude Sonnet 5.6, Claude Fable 5.2 and Claude Mythos 5.2 treat a tool change as a history edit that can cause a 400. Pinning the tool list takes beta `mcp-client-2026-09-15` on every request, replacing `mcp-client-2025-11-20`, and each assistant message returned unchanged with its `mcp_tool_listing` blocks.

```python
response = client.beta.messages.create(
    model="claude-opus-5-6", max_tokens=1024,
    betas=["mcp-client-2026-09-15"],
    mcp_servers=[{"type": "url", "url": "https://example/sse", "name": "materials"}],
    tools=[{"type": "mcp_toolset", "mcp_server_name": "materials"}],
    messages=messages,
)
messages.append({"role": "assistant", "content": response.content})
```

The beta is available on the Claude API and Claude Models on Google Cloud (Anthropic managed).